The platform engineer at a ticketing startup manages the team's Claude Code add-ons as plugins. She wants Anthropic's Claude API reference material to arrive the same way, with steps she can paste into the onboarding guide.

The `claude-api` skill, an open-source Agent Skill with API and SDK documentation, can be installed as a Claude Code plugin. The shortest route is to ask Claude Code in plain language:

```text
Install the claude-api plugin from the anthropics/skills plugin marketplace
```

For the guide she prefers the manual route, which takes two commands in order. The first adds the marketplace and the second installs the plugin:

```text
/plugin marketplace add anthropics/skills
/plugin install claude-api@anthropic-agent-skills
```

The names differ between the lines: `anthropics/skills` when adding the marketplace, and `anthropic-agent-skills` after the `@` when installing.